# The list moves, eligibility holds: versioning in Anthropic's ZDR check

On the models covered by Anthropic's eligibility check, a platform built on Claude may offer zero data retention (ZDR) only to eligible end customers, meaning customers that have a direct agreement with it and meet Anthropic's criteria. One way to check the criteria is to match customers against Anthropic's eligibility list, then mark each eligible customer's user profile with the `elst_` ID of the list version used.

The list changes by version. Whenever Anthropic adds or removes companies, the result is a new version, and this makes the ID a change signal. A platform repeats the first request of the API download, compares the returned ID with the one it holds, and fetches the new file if the two differ.

Versions can also be retired. An attempt to mark an end customer with a retired version's ID fails with `400`. Swapping in a newer ID is only half of the remedy, because the mark names the version that was matched against. The platform matches the customer against the newest version first and then marks them with that version's ID.

A customer's standing doesn't follow the list's revisions. What counts is whether the customer was eligible when the platform first served them with ZDR. If so, they remain eligible after coming off the list, unless Anthropic tells the platform otherwise.

Claude Opus 5.6 sets this moment by date. For that model, the end customer must be eligible the first time the platform serves them with ZDR on or after February 1, 2027.